Code Mode in Claude Code, an experimental feature in which Claude writes JavaScript that makes tool calls, has a limit on long-running code. Unless the code can run in the background, the user waits for it to finish, and it stops after ten minutes. Both the wait and the ten-minute stop apply to code that can't run in the background. A user planning long work should weigh this before turning Code Mode on.